**Q: I'm trying to install skill-creator in Claude Code and it says the plugin isn't found in marketplace "claude-plugins-official". Has it been removed?**

Don't assume so yet. A message of the form `Plugin "<name>" not found in marketplace "claude-plugins-official"` can mean that your local copy of the marketplace catalog is out of date. Refresh the catalog and then retry the install, entering both commands at the Claude Code prompt:

```text
/plugin marketplace update claude-plugins-official
/plugin install skill-creator@claude-plugins-official
```

A stale catalog is only a possible cause, so the retry may print the same message. In that case, consult the "Plugin not found in marketplace" entry in the Claude Code docs.